**`/reload-plugins` says `0 skills`, but my plugin has `SKILL.md` files. Older Claude Code build. Did they fail to load?**

Not necessarily. On Claude Code versions before v2.1.246, the skills count in the `/reload-plugins` summary included only a plugin's `commands/` entries. Skills defined in `SKILL.md` files weren't counted, so a reload could load them and still report `0 skills`.

On one of those versions, that number can't tell you whether your `SKILL.md` skills loaded. Type `/` to see whether they appear, and check whether the summary added `N errors during load. Run /plugin for details.` That line shows up when something failed to load, and the **Errors** tab in `/plugin` holds the messages.